**Failing CI for MCP skills that advertise no digests**

A skill with no advertised digests passes the MCP Inspector CLI's `--verify` check by default: the report marks it as unverifiable, yet the exit code stays `0`, so a CI job keeps going. A team that wants such a skill to stop the build needs a non-zero exit, and code `9` is the one assigned to this case. Adding `--require-digests` next to `--verify` produces it. Substitute the server command, URL or config entry for `<server>`:

```bash
mcp-inspector --cli <server> --method skills/list --verify --require-digests
```